**AWS Signature Version 4 for Bedrock Archive Session**

AWS Signature Version 4 is how Anthropic's example request authenticates to Archive Session, the beta Claude API endpoint that archives a Managed Agents session on Amazon Bedrock. In curl it takes three pieces. `--aws-sigv4` names the region and the service `bedrock`, `--user` supplies the access key ID and secret access key joined by a colon, and the `x-amz-security-token` header carries the session token:

```bash
--aws-sigv4 "aws:amz:$AWS_REGION:bedrock" \
--user "$AWS_ACCESS_KEY_ID:$AWS_SECRET_ACCESS_KEY" \
-H "x-amz-security-token: $AWS_SESSION_TOKEN"
```